# Questions about hard-to-reverse actions in the Anthropic Terraform provider

**Why did `terraform destroy` stop with an error and leave my resource in place?**
Deletion protection is one cause. Some of the provider's resources carry it, it starts out enabled, and as long as it is on, destroy halts with an error instead of archiving or deleting.

**Can I get a destroyed workspace back?**
Destroying `anthropic_workspace` archives the workspace permanently, and its Developer API keys are archived with it.

**Which other organization resources are archived for good?**
An `anthropic_service_account` is archived permanently along with its service account keys. The same permanent archiving applies to `anthropic_federation_issuer` and `anthropic_federation_rule`. By contrast, destroy deletes an `anthropic_telemetry_destination`.

**I archived the workspace that used my encryption key. Can I now delete the key?**
No. Destroy on `anthropic_external_key` deletes the key configuration only when no workspace uses the key, and an archived workspace still counts. Attaching a key to a workspace can't be undone.

**Then how do I take that key out of my configuration?**
Use a `removed` block with `lifecycle { destroy = false }`, which stops Terraform from managing the key without trying to destroy it:

```hcl
removed {
  from = anthropic_external_key.workspace_key

  lifecycle {
    destroy = false
  }
}
```

**What can go wrong when I point an existing configuration at a different organization?**
The provider can stop with `Resource belongs to another organization`. It can also produce a plan that creates a resource again. Applying that plan leaves the original resource outside Terraform, so check the plan for unexpected creations after switching organizations.